A recipe-planning app measured its speed changes on the Claude model it runs today. Testing then suggested that a different model, at another effort level, might suit it better. The developer plans to copy the earlier savings over and add up the seconds.

That arithmetic gives an estimate only, because a change measured on one model is only an estimate on another. A measured latency search on the Claude API handles this directly. It sweeps model x effort x thinking, calls each combination of those three a **configuration**, and carries the best ones forward. Sets of other changes switched on together are called **combinations**.

The developer should run each combination on each configuration carried forward and put all the results in one table. The comparison then rests on measurements taken on the model that would actually serve the recipes.